One shared helper function builds every Claude API request for a bike-rental app, and the team wants it to support running inference in the United States only. The app uses Claude Sonnet 4.6 for route advice and Claude Haiku 4.5 for short confirmations, so adding one setting everywhere looks tempting.

The setting is the `inference_geo` parameter, which only Claude 4.6 and later models support. On Sonnet 4.6, `inference_geo: "us"` selects US-only inference and multiplies token prices by 1.1. The default, `inference_geo: "global"`, uses global routing at standard pricing.

Models earlier than Claude 4.6, Haiku 4.5 among them, don't accept the parameter: a request that includes it returns a 400 error. Those models always bill at standard prices. The helper should therefore check the model and attach `inference_geo` only when the request goes to Claude 4.6 or later.